Amara curates a plugin marketplace for a design agency. She deliberately left one listing without a locked commit, and the next morning's automated pull request tried to lock it anyway.

The nightly job is `bump-plugin-shas`, a GitHub Action in the anthropics/claude-plugins-community repository that refreshes pinned commit SHAs for external entries. Unless it is told otherwise, the nightly run re-pins an entry that was left unpinned on purpose. The fix is the `sha-exempt` input, empty by default, which lists deliberately unpinned plugin names for the action to skip:

```yaml
with:
  sha-exempt: some-plugin
```

It is the same list that the companion `validate-plugins` action uses, so Amara gives both actions the same names. An exempt entry has no SHA at all; a plugin that should keep an existing pin unchanged belongs in `freeze-shas` instead.